**Q: We're on GitHub Enterprise Server with our own runners. I assume the Claude Security action runs there like any other action?**

It does not. The Claude Security plugin's GitHub Action works only on GitHub-hosted Linux runners on GitHub.com. GitHub Enterprise Server is not supported, and neither is GHE.com (data residency). The sample workflow marks the runner line as one to keep:

```yaml
runs-on: ubuntu-24.04 # Keep this: only GitHub-hosted Linux runners work.
```

Two more limits concern when a scan can run. Scanning in a merge queue is not supported, and scanning on push events is not supported either. Also, by default, a pull request that comes from a fork fails the job.